**Should I type short official-sounding keywords into /policy-lookup, like a search box, or write out my real situation?**

Write out your real question. The policy-lookup skill in Anthropic's human-resources plugin offers users two tips. The first is to ask in plain language: it says "Can I work from Europe for a month?" is better than "international remote work policy." The second is to be specific, and its example is that "PTO for part-time employees in California" gets a better answer than "PTO policy." In that second pair, the stronger request adds the type of employment and the location to the bare topic of paid time off.